Whether a clinic's student-facing skills "get the work done" or "teach the student to do the work" depends on one supervisor-authored file in Anthropic's legal-clinic plugin. It supplies the intake questions, determines the assist, guide or teach posture that drafting skills adopt, sends chosen items through review gates to the supervisor, and places other plugins' skills inside a supervision layer via cross-plugin checks. Each student-facing skill consults it before generating output. This description, including the comparison of the supervisor guide to a dial, comes from the `/legal-clinic:build-guide` skill that helps author it.